# Lab exercise: migrating a tool-using agent with the `/claude-api` command

**Setup.** You have a project that calls Claude Opus 4.6 on the Claude API with extended thinking (a fixed `budget_tokens` value) and the beta `interleaved-thinking-2025-05-14`. The goal is adaptive thinking, where `output_config.effort` sets the depth. Save results from the current version first, because step 4 needs them.

**Step 1: preview.** This prompt reports what would break and leaves the code alone:

```text
/claude-api check what moving off extended thinking changes in this project, as https://platform.claude.com/docs/en/build-with-claude/extended-thinking/migration describes. Don't edit code.
```

**Step 2: migrate.** This prompt changes the existing project:

```text
/claude-api migrate from extended thinking to adaptive thinking in this project, as https://platform.claude.com/docs/en/build-with-claude/extended-thinking/migration describes
```

**Step 3: inspect the betas.** Confirm that `interleaved-thinking-2025-05-14` has been removed. The agent keeps the ability to think between tool calls, because adaptive thinking includes interleaved thinking with no beta. Extended thinking needed a beta for it and offered it on only some models.

**Step 4: replay real requests.** Do this while production traffic is still on the old configuration. Record three things for a sample of requests and compare them with the saved results: answer quality, latency, and the response field `usage.output_tokens_details.thinking_tokens`.

**Step 5: check how responses ended.** Look for any `stop_reason` of `max_tokens`. The thinking and the answer both have to fit within `max_tokens`, so give them more room by raising it, or lower the effort level.